**Briefing: the four environment variables of `@quickdesign/cli`**

The QuickDesign CLI reads four environment variables. Two concern the QuickDesign API and the user's token, and two concern Supabase, which the `design` subcommands reach through PostgREST, its REST interface.

| Variable | What it overrides | Default |
| --- | --- | --- |
| `QUICKDESIGN_BASE_URL` | API base URL | `https://app.quickdesign.io` |
| `QUICKDESIGN_TOKEN` | The stored token | Token in `auth.json` |
| `QUICKDESIGN_SUPABASE_URL` | Supabase REST base | The production project |
| `QUICKDESIGN_SUPABASE_ANON_KEY` | Supabase API key | A production key shipped in the binary |

**Precedence.** When `QUICKDESIGN_TOKEN` is set, it wins over whatever `quickdesign login` saved in `auth.json`.

**Scope of the two Supabase variables.** They differ in reach. `QUICKDESIGN_SUPABASE_URL` is used only by the `design` subcommands. `QUICKDESIGN_SUPABASE_ANON_KEY` is used by those same subcommands and also for token refresh. The `design` subcommands call PostgREST directly, and row-level security (RLS) scopes the data to the user.

**Accepted key formats.** The anon key variable takes either the legacy anon JWT or the new key that begins with `sb_publishable_...`.

**Replacing the key.** The shipped production default can be replaced, for example after a key rotation, in either of two ways. One is the environment variable, and the other is the config file:

```bash
export QUICKDESIGN_SUPABASE_ANON_KEY="<your supabase anon key>"
# or
quickdesign auth config set supabase_anon_key <key>
```